**Where uncertainty goes, and what gets emphasis**

*On my custom results page for a Claude API eval hillclimb, I put all the score intervals in a footnote and bold any variant that beats baseline. A reviewer objected. What's the convention?*

Your reviewer is right about both. The interval, or the words "within noise", belongs directly beside the score it qualifies, so nobody reads the number without its caveat. Colour and bold are reserved for changes that clear noise. A variant that edges past the baseline by less than the noise keeps plain styling and carries its interval or the "within noise" label; only a difference that clears noise gets highlighted.